**Q: Say someone important isn't attached to my Salesforce opportunity, and maybe isn't a contact yet either. What does the `crm-autopilot` cleanup do about that?**

The cleanup checklist of `crm-autopilot`, a skill in Anthropic's small-business plugin, reads the `OpportunityContactRoles` subquery to see who is associated with a Salesforce opportunity. When a person is missing, the person's record is dealt with first. They are created as a `Contact`, or, if they already exist as an unconverted `Lead`, that is reported. Only after this step is an `OpportunityContactRole` proposed to tie them to the deal. The skill tells Claude to announce both the `Contact` and the role before writing either one.